**I'm coding a guard that blocks my loop from sending a "running" result where the API won't allow it. What's the full deny list?**

A running result is a `tool_result` with `"status": "running"`, and sending it first makes a call async on the Claude API. Have your guard refuse it for these calls:

- Calls to a server tool
- Calls to a tool of the MCP connector
- Calls to the wait tool
- Calls that Claude's code made (programmatic tool calling)
- Calls whose result has `tool_reference` blocks
- Calls to an Anthropic-schema client tool, such as bash, text editor, memory, or computer use
- Calls whose tool the request no longer defines

For a result with `tool_reference` blocks, let the tool finish, then send the blocks in one final result as the call's first result.